**A refused save that is not a bug**

Before filing a bug report, a developer of a subtitle-timing tool lists her symptoms in claude.ai: explanations on older security sign-offs have vanished, and some of those checks reject a new status. Both began when the organization's data-handling settings changed.

One behavior explains both. On the Security posture page, attestations record how an organization stands on security controls, and comments are the written answers saved with them. Once settings stop the organization from saving comments, earlier comments stay stored but the page hides them. To protect a hidden comment, the page usually refuses to save when someone attests to that control again.

The refusal is not guaranteed. If a save goes through, it can delete the hidden comment, and clearing the attestation deletes it. If she might need those comments, she should contact her Anthropic account team first.